The chief operating officer of a mid-sized manufacturer has watched several AI pilots start and fade because nobody was responsible for them. She wants to know who should be in charge.

TAMKO Building Products, a roofing shingle maker that uses Claude, handled this by assigning ownership. According to Chairman and CEO David Humphreys, TAMKO gave AI "real owners, the same way we would any other operational priority." He named two in particular. An AI Architect, who sits inside IT, builds and secures the connections to the company's systems. An executive steering committee meets monthly, and its job is to make sure TAMKO spends first on the work with the biggest payback. Humphreys described this structure to Anthropic when asked what he put in place to make AI adoption stick.